**Q: Some of our customers technically qualify, but we aren't giving them Enterprise Frontier Safeguards or ZDR. How do we serve them through the Claude API?**

Handle them the same way as customers who aren't eligible. Anyone who gets neither Enterprise Frontier Safeguards (EFS) nor zero data retention (ZDR) from your platform still needs a user profile. Create one if they have none, and don't mark it as eligible. Their requests carry the profile's ID and go through your workspace without EFS.

Never route them through the workspace with EFS on. EFS applies to every request there, and your bucket holds its safety data.

Before sending traffic, check Access Transparency. If it's on for the non-EFS workspace or your whole organization, Anthropic can refuse these requests, so ask your Anthropic account team first.